**Q: I want to see what my tool sends back to Claude mid-loop, but I'm worried that asking for the result will execute the tool twice. Will it?**

It won't. On the Anthropic Python SDK's beta tool runner (`client.beta.messages.tool_runner`), `runner.generate_tool_call_response()` returns the tool_result message that the runner sends next. The runner caches that response and reuses it internally, so peeking at it does not re-run the tool. The Claude Cookbook zoom-tool notebook relies on this to display each magnified crop as it is produced, calling the method only when the current message contains tool calls:

```python
for message in runner:
    called = [block for block in message.content if block.type == "tool_use"]
    if called:
        peek = cast(Any, runner.generate_tool_call_response())
        for tool_result in peek["content"] if peek else []:
            ...  # inspect tool_result["content"]
```